**I committed a setting to `.claude/settings.json` and my teammates pulled it, but Claude Code ignores it on their machines. I thought any key works in the shared file.**

Some keys don't. Claude Code disregards certain keys when they come from a file in a repository. Look the key up in the All settings index and check its scope: anything other than `Any file` is a sign that the shared project file may not be able to set it. A few of those restricted keys can still be switched off from a repository file, and the Scope line of the key's entry tells you when that's allowed.

The `env` key has its own case. Telemetry export variables placed there never take effect from the shared file, except for a few values that turn things off.